The system card for Claude Opus 4.8 is the document to open when reviewing the model's safety evaluations. Anthropic hosts it at https://www.anthropic.com/claude-opus-4-8-system-card. It concerns Claude Opus 4.8 specifically, the model released on May 28, 2026 and called with the ID `claude-opus-4-8` on the Claude API, which now has the status Active (legacy).